**Function Health on the Claude marketplace**

Function Health is one of the listings on the Claude marketplace, at claude.com/marketplace/plugins/function. Its one-line description reads "Lab test insights, health answers, nutrition plans," and the page carries an "Add to Claude" button.

The listing is addressed to Function members. It says that these members can do three things: securely view their lab test results, ask health questions, and get nutrition plans. The three activities line up with the three parts of the short description, with lab results matching "lab test insights," questions matching "health answers," and nutrition plans appearing in both.

Beyond what members can do, the listing describes the Function service itself. By its account, Function includes 160+ lab tests per year. It gives three purposes for those tests: to monitor 1,000+ diseases, to help uncover possible causes of unexplained symptoms, and to create "a roadmap for feeling your best." The second purpose is worded with qualifiers, since the tests are said to help uncover causes that are possible.

The listing also names the areas that the testing covers. Four are organs or glands: the heart, thyroid, liver and kidneys. The others are hormones, toxins, nutrients, inflammation, autoimmunity and immunity. The list ends with "and more," so the ten named areas are presented as a partial list. These figures and areas are claims made in the Function Health listing.